Suppose a lab machine that you connected to Claude Science (beta) is signed in with the wrong Claude account. Logging out of Claude Code on it leaves that account unchanged. To move the machine, or any server or cluster used as your own compute, to a different account, run the **Add compute** command with `--switch-account` appended as the final part.